**`app.downloadFile`: the export route out of the MCP App sandbox**

`app.downloadFile`, from `@modelcontextprotocol/ext-apps` 1.1.2 or later, is the call that every export from an MCP App must go through. An MCP App is an interactive UI attached to an MCP server, and Claude runs that UI in a sandboxed frame. Inside the frame, three browser techniques start no download: an `<a download>` link, a `blob:` URL, and a `data:` URL. Sending the file's contents through `app.downloadFile` replaces all three. Claude then asks the user to confirm, in the places where it offers downloads.